**Q: Using Claude Code from the browser. Can I message a subagent while it's running, and can I flip fast mode for a Remote Control session?**

The Claude Code 2.1.345 release (December 10, 2026) added both, each with conditions. A running subagent's panel gained a message box in most new cloud and Remote Control sessions; for Remote Control, this needs Claude Code v2.1.339 or later. It covers most new sessions, so some may lack the box. For Remote Control, the Fast mode switch was added to the model menu at claude.ai/code. It is shown in sessions where fast mode is available and requires Claude Code v2.1.340 or later. If either control is missing in Remote Control, run `claude --version` to check your installed version.